Scoring free-text answers from a retrieval augmented generation (RAG) system calls for a pass or fail result on each question, along with a reason that a person can read. The Claude Cookbook RAG guide of July 2, 2024 got both by having Claude 3.5 Sonnet act as a judge over answers written by Claude 3 Haiku. Each Generated Answer was set against a reference Correct Answer, and a failing verdict came back in this shape:

```xml
<content>
<explanation>...</explanation>
<is_correct>false</is_correct>
</content>
```

A passing answer carried `true` in the same `is_correct` tag.